**The single route from a session to the egress proxy**

Once a proxy-authorization flag is set on a Claude Code self-hosted runner (`--proxy-authorization-command` or `--proxy-authorization-file`, v2.1.238+), sessions have one route to your proxy: the local listener that the runner starts to attach `Proxy-Authorization`. The runner adjusts three things in every session's environment. It strips spellings of `HTTPS_PROXY` and `HTTP_PROXY` that you didn't set, it fixes `NO_PROXY` at the value the runner itself has, and it drops `ALL_PROXY`. This behavior belongs to self-hosted environments, which Team and Enterprise plans have in public beta.